**Q: Our Claude Code allowlist has a `skills-dir` line that doesn't point to any marketplace. It looks like leftover clutter, so I can delete it, right?**

Keep it unless you want skills-directory plugins to stop loading. Those are plugins that users keep under `~/.claude/skills/` or a project's `.claude/skills/`, in folders that carry a `.claude-plugin/plugin.json`. The entry matches no marketplace, but a `strictKnownMarketplaces` allowlist in managed settings needs it for these plugins to work:

```json
{
  "strictKnownMarketplaces": [
    { "source": "github", "repo": "anthropics/claude-plugins-official" },
    { "source": "skills-dir" }
  ]
}
```

Remove `{ "source": "skills-dir" }` and Claude Code stops loading them. Plain skills, meaning a `SKILL.md` without that manifest, aren't subject to the allowlist. If you lock any customization type with `strictPluginOnlyCustomization`, skills-directory plugins stop loading even with the entry present.